Over a year, Diego's instruction file for his monorepo grew to include a twelve-step release checklist and pages of notes relevant only to the billing folder. It loads even when he is fixing CSS.

In Claude Code, a CLAUDE.md file should hold only facts that Claude needs in every session: build commands, conventions, project layout, and "always do X" rules. An entry that is a multi-step procedure, or that matters for only one part of the codebase, belongs in a skill or a path-scoped rule instead.

Diego can move the release checklist into a skill. The billing notes can become a rule under `.claude/rules/`, where large projects split instructions into topic-specific files scoped to particular file types or subdirectories. What stays in CLAUDE.md is the short set of facts that applies everywhere.